**Q: I've built a small demo and want to add it to anthropics/claude-code-playground. Is the checklist in the pull request template all I need to go through?**

No, that one is the short version. The full list is the pre-flight checklist in `_template/PREFLIGHT.md`, and the anthropics/claude-code-playground repository asks contributors to work through it for every entry before opening a pull request. An entry is a folder in the repository with its own README. The checklist covers matters such as publicly available models, secrets, dependency licenses, trademarks, copyright headers and transcripts. It also sets a rule for doubtful cases: "If any item is not a clear yes, stop and ask." A hesitant or partial yes on any item means pausing to ask before the pull request goes up.